The long tail, in eval hill-climbing on a Claude-powered app, is a set of many small failure buckets that each cost one or two cases. It persists because of how the per-round analyzer selects its target: it looks for the single behavior that most often costs the grade. That order is worst-bucket-first and never arrives at the small buckets. The remedy is a one-shot breadth pass, which drafts minimal coverage for every uncovered dimension and applies all of it at once.